**Organization Admin, Owner and Primary Owner in CMEK setup**

Organization Admin is the Claude Platform role that sets up customer-managed encryption keys (CMEK) with Google Cloud KMS. That admin also needs a workspace that retains data, and a new one is ideal, because existing data stays under Anthropic's key. Owner and Primary Owner are the matching roles on Claude Enterprise, where the person should first know which features turn off or change with CMEK.